A research director at an engineering firm has three questions: whether the firm could get Claude Mythos 5.1, whether any grants exist, and how Anthropic secures stored usage data. He has been forwarding them among colleagues without finding who can answer.

All three go to the firm's Anthropic account team. Organizations contact their account team to inquire about limited-availability models, grants, or Anthropic's security and privacy controls.

Claude Mythos 5.1 is a Covered Model, meaning that Anthropic has designated it for additional safeguards because of its capabilities. Like Claude Mythos 5.2 and Claude Mythos 5, it has limited availability and is open only to approved partners under limited access programs. Contacting the account team is the way to ask, while access itself depends on being an approved partner. Claude Fable 5.2, Claude Fable 5.1, and Claude Fable 5 are generally available Covered Models.